The `deadlines` skill of the legal-clinic plugin, in Anthropic's claude-for-legal repository, normally compares an entered due date with a plausibility band, a typical range for that deadline type. When no band is known for the entry's `type:`, as with an unusual filing or a non-standard deadline, the skill does not sanity-check the date. It writes the entry and notes in the `warnings:` field that no plausibility band applies.